Procurement at a landscaping-design software company won't schedule work until it knows which paperwork applies. The developer has requested zero retention on Claude's most capable models, with safety records kept in the company's bucket, and the form asks for release status and governing terms.

The offering is Enterprise Frontier Safeguards (EFS), and its status is beta. It is available under the organization's agreement with Anthropic, such as the Internal use only terms, the Commercial Terms of Service (`https://www.anthropic.com/legal/commercial-terms`), and the Service Specific Terms (`https://www.anthropic.com/legal/service-specific-terms`). Those three are examples, so the developer should point procurement to the company's actual agreement.

On Claude Platform there is also an acceptance step. Once Anthropic confirms that the organization is eligible for EFS, an Organization Admin accepts the terms from the Programs page in the Claude Console.